`chat_messages` is the history tool of the Claude Code iMessage plugin. It reads the Messages database `chat.db` directly and returns recent history as conversation threads. Each thread is labelled **DM** or **Group**, lists its participants, and then gives timestamped messages, oldest first. The default is 100 messages per chat. Called without `chat_guid`, it shows every allowlisted chat at once; called with one, it drills into that chat.